A 400 from Claude Haiku 5.5 after thinking is switched off may come from a conflicting pair of settings. The model allows `thinking: {"type": "disabled"}` solely at effort `high` or below, and it rejects a Claude API request that combines the disabled type with `block_binding`. A harness that wants thinking blocks discarded after a history edit (the `drop_block` mode, which relies on `block_binding`) has to change the thinking type to this one:

```
thinking: {"type": "adaptive"}
```